**Q: When I send a `/bug` report from Claude Code, does it ship my whole last API request, including whatever I put in `CLAUDE_CODE_EXTRA_BODY`?**

Not since version 2.1.273. That Claude Code release changed both `/bug` and `/feedback` reports so that, from the last API request, they include only the model-behavior params. Those are three things: the model, the system prompt and the tools.

Two categories are left out of what the report takes from that request: the request metadata and any `CLAUDE_CODE_EXTRA_BODY` fields. Note that the system prompt and the tools from the last request are still part of the report.